A sign-making shop wants an agent to prepare cutting jobs with command-line software that is installed on the workshop PC wired to the laser cutter. The developer's first attempt copies the agent's suggested commands out of a chat and runs them by hand.

Claude Managed Agents can run those commands in the workshop through a self-hosted environment. An agent's tools, such as bash commands, file operations and code, execute wherever the environment's `config.type` says, and the field has exactly two values:

- `"cloud"` runs the session's container on Anthropic's infrastructure.
- `"self_hosted"` moves tool execution to the developer's own infrastructure.

Because the software and the cutter are on the shop's hardware, `"self_hosted"` fits. What moves is tool execution, and the agent loop itself runs on Anthropic's orchestration layer. A job needing nothing from the workshop could use `"cloud"`.